A trainee at a wealth management firm has Claude's analysis of a technology portfolio in front of him and is unsure which result to cite for each question his supervisor raised. In the Analyze phase of a portfolio performance review with Claude, the four analyses serve separate purposes. For how the whole portfolio performed across different time horizons, he uses the weighted returns. For alpha generation, he looks at the benchmark comparison, which in the example sets each holding's total return against the NASDAQ-100 index. Execution quality is indicated by the earnings surprise analysis, meaning which positions beat or missed expectations last quarter. Potential rebalancing candidates come from the valuation assessment, which compares each stock's forward price-to-earnings ratio to its 5-year average.